A platform engineer at a game studio has two projects. One team wants Anthropic to host its setup, and the other wants to host its own. She assumed this meant learning two unrelated APIs.

Both cases go through the same beta Claude API call, `POST /v1/environments`, and the `type` inside `config` decides which kind is created. Setting `"type": "cloud"` makes an Anthropic Cloud environment, which also accepts two optional fields: `networking` for the network policy and `packages` for software to install. Setting `"type": "self_hosted"` makes a self-hosted environment, and `type` is the only field that config has.

```json
{"name": "studio-cloud", "config": {"type": "cloud", "networking": {"type": "unrestricted"}}}
```

```json
{"name": "studio-own-hosting", "config": {"type": "self_hosted"}}
```

Network rules and package lists therefore belong only in the first body.